Typography students at a design school work in claude.ai, and their instructor is building a helper that lays out type specimen sheets. It needs a JavaScript package, a Python package and sample files kept in a GitHub repository. Can all three be fetched on the fly?

For an Agent Skill running on claude.ai, they can. A Skill is a folder of instructions and scripts that Claude uses inside a code execution environment, and on claude.ai that environment can install packages from npm and PyPI and pull from GitHub repositories. The instructor should still name the required packages in the Skill's `SKILL.md`.

These abilities are specific to the platform. If the school later moves the helper into its own app on the Claude API, the Skill will have no network access and no runtime package installation, so the installs and the GitHub pull would not carry over.